`retrieve()` is the polling call for message batches in the Claude PHP SDK. After `create()` has submitted a group of Claude API requests, code calls `$client->messages->batches->retrieve($batch->id)` again and again, checking `processingStatus` on each response. Polling stops when that value is `'ended'`, and the results can then be read with `resultsStream()`.

```php
while ($client->messages->batches->retrieve($batch->id)->processingStatus !== 'ended') {
    sleep(30);
}
```

The 30-second pause is an arbitrary choice for this example.